`stopToDiagnose()`, `stopToDiagnoseVideo(stream?)`, `releaseMediaStream(stream)` and `cleanup()` are the calls of the tear-down and cleanup step in the Zoom Probe SDK. The probe-sdk skill in the Zoom plugin for Claude places this step fifth and last in the lifecycle. It lists the two stop calls as alternatives, then the stream release, then the cleanup.

```text
stopToDiagnose() / stopToDiagnoseVideo(stream?)
releaseMediaStream(stream)
cleanup()
```